Estimating the cost of reusing cached tokens starts with the model name, because no single rate covers all Claude models. Claude Opus 5.5, Opus 5.6, Sonnet 5.5, and Sonnet 5.6 bill 5% of base input price, so $4 / MTok on Claude Opus 5.5 becomes $0.20 per million tokens. Claude Fable 5.1, Fable 5.2, Mythos 5.1, and Mythos 5.2 bill 2.5%, and the remaining models bill 10%. These three tiers set the prompt cache read price.